**`rbac_group_id` path parameter**

`rbac_group_id` is the one path parameter of the Claude API's Get RBAC Group endpoint. Its type is string, and it holds the ID of the RBAC (role-based access control) Group to retrieve. As a path parameter, it is written into the URL itself, in place of the placeholder in braces:

```
GET /v1/organizations/rbac_groups/{rbac_group_id}
```

The endpoint, like the rest of the RBAC Groups API, is available to Claude Enterprise organizations only.